`This model needs a newer version of Claude Code` is a turn failure in claude.ai/code on a self-hosted environment (public beta on Team and Enterprise plans). It means the Claude Code version your runners start sessions with is older than the session's model requires, so the API rejects the request. Upgrade the runners to the version named in the message, or a later one. Until the upgrade is done, developers can choose a different model in the session.